When a single workspace needs to join the workspace list of a Claude API telemetry destination (an organization's registered OpenTelemetry destination), the caller does not have to replace the whole list with an update. One POST request that carries the destination's ID and the workspace's ID in its path adds that workspace alone. The beta endpoint is `POST /v1/organizations/telemetry_destinations/{destination_id}/workspaces/{workspace_id}`, titled Add a Telemetry Destination Workspace.